Logging that agents can work with, an asset map that stays current, infrastructure that resists and recovers from attack, and faster patching are four longer-term aims Anthropic sets for security teams, each paired with a first step that can be taken immediately. Numbered one to four, they are titled "Build observability that agents can use," "Build an evergreen estate map," "Design infrastructure for resilience and flexibility" and "Shorten vulnerability and patch timelines" in Michael Moore's article "Seven security projects for defenders to start now."